# A line in the incident log that changes the upgrade plan

While preparing an upgrade, an engineer at a sailing route-planning app reads an old incident note: the encryption key of their self-hosted Claude Managed Agents server was swapped out because it might have leaked. He wonders whether that closed matter still needs action.

It does. If the encryption key was ever rotated because of a possible leak, the operator replaces the signing key as part of the upgrade, on Kubernetes or Docker Compose. The slot for this step is specific:

1. Make the encrypted database backup and confirm it showed no error.
2. Replace the signing key.
3. Start the new release, which migrates the database and then starts the server.

The trigger is a past rotation prompted by a suspected leak, however long ago it happened.